An online auction house wants a staff member to sign off on every call its lot-management agent makes with one toolset. The developer changed the toolset-wide setting, but the tool that lowers reserve prices still runs unattended.

In Claude Managed Agents on Amazon Bedrock (beta), a permission policy decides whether a tool call runs or waits, and it can be set at two levels. The toolset has one in `default_config.permission_policy` (Java, PHP: `defaultConfig.permissionPolicy`; C#, Go: `DefaultConfig.PermissionPolicy`). Per-tool entries in `configs` (C#, Go: `Configs`) can name their own, and an entry's policy overrides the toolset's. The reserve-price tool's entry named `always_allow`.

To require a person's approval, put this value on the toolset and on every entry that names a different policy:

```json
{"type": "always_ask"}
```

An update replaces the agent's `tools` (C#, Go: `Tools`), so the developer must also resend everything there that should remain.